**Beta availability and the Amazon Bedrock caveat**

Claude Managed Agents has beta status on the Claude API, Claude Platform on AWS, Amazon Bedrock, and Claude Models on Google Cloud (Anthropic managed). Its beta header is `managed-agents-2026-04-01`. Security configuration is not identical everywhere: on Amazon Bedrock, some settings are not available and some have other defaults. AWS covers what you secure on Bedrock in its page "Security and IAM roles for Claude Managed Agents".